Regular audits of routing decisions are how a support team learns whether its Claude-based router treats customer demographics evenly. Each audit searches for potential biases and compares how accurately tickets from different groups are assigned. The aim is accuracy that holds steady, within 2–3 percent, across all customer groups. Among the standard benchmarks for routing with a large language model, this fairness check is listed as bias mitigation.